For a token from an external OIDC identity provider to assert workload identity in a Claude Platform organization, three pieces fit together. The provider is registered with the organization, the workload has a non-human identity to act as, and a mapping connects the provider's tokens to that identity and its scopes. In the Admin API these Workload Identity Federation pieces are called federation issuers (`fdis_...`), service accounts (`svac_...`), and federation rules (`fdrl_...`), in that order. Service account keys also act as service accounts. Managing any of the three takes an `org:admin` access token.